Before rolling out a new integration to her support engineers, Hana wants to know exactly which actions it exposes around warnings from monitoring systems and around opening outage records. A marketing summary is not enough for her; she wants the actual names.

The Claude marketplace listing for the incident.io connector names its tools individually. Four of them concern alerts:

```
alert_list
alert_show
alert_source_list
alert_stats
```

Two concern incidents:

```
incident_create
incident_list
```

These sit alongside the listing's claims that the connector lets users declare and triage incidents and analyze alert noise and incident trends across an organization. Hana can note that the alert group has four tools, including alert_source_list and alert_stats, while the incident group has two, incident_create and incident_list. The connector is added through the listing's "Add to Claude" option.